**A regional host and a workspace header for skill uploads**

A skill version upload whose host name contains an AWS region, and whose headers include `anthropic-workspace-id: $ANTHROPIC_AWS_WORKSPACE_ID` next to `Authorization: Bearer $ANTHROPIC_AWS_API_KEY`, looks like this in curl:

```bash
curl https://aws-external-anthropic.$AWS_REGION.api.aws/v1/skills/$SKILL_ID/versions \
    -H 'Content-Type: multipart/form-data' \
    -H 'anthropic-version: 2026-10-21' \
    -H "Authorization: Bearer $ANTHROPIC_AWS_API_KEY" \
    -H "anthropic-workspace-id: $ANTHROPIC_AWS_WORKSPACE_ID" \
    -F 'files[]=@/path/to/file'
```

The skill's files go in `files[]` as multipart form data. This is how the Create Skill Version endpoint is called on Claude Platform on AWS.